**Q: I've got my AWS keys and region sorted out for Claude Platform on AWS, but nothing in the URL says which workspace I mean. How do I tell it, when I'm listing a Managed Agents session's events?**

Send the workspace ID in a header named `anthropic-workspace-id`. The List Events request for a Claude Managed Agents session (beta) on Claude Platform on AWS adds it as the last line here:

```bash
curl https://aws-external-anthropic.$AWS_REGION.api.aws/v1/sessions/$SESSION_ID/events \
    -H 'anthropic-version: 2026-10-21' \
    -H 'anthropic-beta: managed-agents-2026-04-01' \
    --aws-sigv4 "aws:amz:$AWS_REGION:aws-external-anthropic" \
    --user "$AWS_ACCESS_KEY_ID:$AWS_SECRET_ACCESS_KEY" \
    -H "x-amz-security-token: $AWS_SESSION_TOKEN" \
    -H "anthropic-workspace-id: $ANTHROPIC_AWS_WORKSPACE_ID"
```

Put your workspace's ID in `ANTHROPIC_AWS_WORKSPACE_ID`. The AWS URL holds only the region and the session ID. Google Cloud (Anthropic managed) works differently and places the workspace ID in the URL path.